A technical writer is cataloguing the files of the partner-built Zoom plugin in Anthropic's knowledge-work-plugins repository for his team's onboarding notes. In the folder for Zoom Contact Center web integrations he finds a checklist file, and he needs to know whether the skill starts from it and whether the skill must have it.

The file, `RUNBOOK.md` under `skills/contact-center/web/`, answers both questions about itself. Titled the Contact Center Web 5-Minute Preflight Runbook, it states that the skill entrypoint is `SKILL.md`. It also calls itself "an operational convention (recommended), not a required skill file."

In his notes he records `SKILL.md` as the place where the skill begins, and he lists the runbook as a recommended checklist to run before deep debugging of a Contact Center web integration.